**Telling success from failure when provisioning a Zoom user and meeting**

A caller of the Zoom plugin's provisioning example checks one boolean to learn the outcome. `success: false` arrives with an `error` string holding the message, while `success: true` arrives with user and meeting details:

```javascript
// {
//   success: true,
//   user: { id: 'abc123', email: 'newuser@example.com', name: 'John Doe' },
//   meeting: { id: '123456789', topic: 'Onboarding Meeting', join_url: '...', ... }
// }
```

If the user was created and meeting creation then failed, deleting that user is optional, and the `deleteUser` call for it is left commented out. The function is `provisionUserWithMeeting`, from the Zoom plugin in Anthropic's knowledge-work-plugins repository.